**The figures block in breakdown-to-next-report**

The figures block is a required part of the output of breakdown-to-next-report, a skill in the Claude for Manufacturing plugin. It covers how many maintenance records the asset has, how many carried usable notes, and how many downtime events and minutes there are. Each number is printed from a query run in the session, listed with that query, and quoted by the prose rather than retyped, per `../../shared/computed-figures.md`. The skill's reason is that a chain summary is where a count most often drifts from the step that produced it.